Claude Code plan mode lets Claude read the codebase without changing anything. File edits stay unavailable until the engineer accepts the plan. Because of that restriction, the mode itself enforces design review ahead of any code generation, at a point when a change of course requires nothing more than editing a document.